Someone who wants an agent to draw up a budget, a forecast, a business plan or a cash flow plan, and then maintain it as a live financial model, can find a plugin for that purpose in the Claude marketplace. The models it works with are composed of items, formulas, dependencies and scenarios. This plugin is called Layerz: Financial Models, and its listing is at claude.com/marketplace/plugins/layerz.